**An old spending cap and a launch date**

Months ago, a finance controller named Elena capped what her whole company could spend each month on its Claude Team plan. The company is now about to move to an Enterprise plan, and she wants nothing to interrupt staff around the launch.

That cap is the org-level spend limit, and it deserves attention before the migration. Once the org-level spend limit is reached, all users lose access immediately. Access returns only when the limit is raised or the new month begins.

Any organization that set a spend limit on its Team plan should therefore consider increasing it before the go-live date of the Team to Enterprise migration. For Elena, raising the limit ahead of that date is the way to keep her colleagues from being locked out.